**Troubleshooting: a Claude Code skill stops before Claude reads it**

A Claude Code skill can embed shell commands with the `` !`<command>` `` syntax. These injected commands run before the skill content goes to Claude, and their output replaces the placeholder. Three messages point to three different problems with them.

`Shell command failed for pattern "..."`

One of the commands ran and failed. The failure takes down the whole invocation rather than a single placeholder, so Claude receives none of the skill's content on that attempt. Read the rest of the error first, because it contains the failing command's output.

`Shell command permission check failed for pattern "..."`

A deny rule matched the command. Claude Code compares every injected command with your permission rules before running it, and it never shows a permission prompt while the skill renders, so there is no dialog in which to approve it.

Deny rules aren't the only permission problem. Outside auto mode, any check result other than allow aborts the invocation. If no rule matches the command, pre-approve it in the skill's frontmatter:

```yaml
allowed-tools: Bash(gh *)
```

This fix has limits. A command caught by a deny rule or an ask rule aborts regardless. Also run `/status`: if the skill appears under `allowed-tools ignored this session`, only managed permission rules apply and the frontmatter entry has no effect.

`No shell command in <name> was run`

One of the skill's shell commands contains a character that the tool doesn't accept. Locate that character in the command and remove it.